masnet-acciones-y-propuestas, one of the skills in the Masnet plugin for Claude, is for doing things in Masnet on the person's behalf. It applies when the person asks to note something, to be reminded of something, to mark tenders (licitaciones) or save them in a folder, to save a filter, or to undo an action. Masnet is a plugin for Chile's public procurement.